Security, permissions, documentation and modernization are among the areas of SuiteCloud development that a Claude marketplace plugin addresses through its skills. Alongside them, the plugin's skills support work on SuiteScript, SDF and UIF SPAs, as well as SAFE Guide best practices. The plugin that includes these skills is NetSuite SuiteCloud, whose listing calls them skills for "key areas of SuiteCloud development."